Running `/claude-api preserved-thinking-migration` in Claude Code locates and repairs code that edits the history in front of `thinking` blocks. The subcommand belongs to the `claude-api` Agent Skill. It matters because preserved thinking holds a block valid only while the `system` prompt, `tools`, and earlier messages are unchanged. Open the repository that builds your requests first, then invoke it:

```text
/claude-api preserved-thinking-migration
```

The check is not free. It sends real Messages API requests that are billed, and it asks for your approval before sending them.